After a prompt change, a pharmacy chain's FAQ bot on the Claude API appeared to get slower and less accurate, so the developer rolled the change back. Her test logs later showed that the stock-lookup tool had been broken that afternoon and that waiting time between retries had been counted as response time.

Her eval, a scored set of test cases, had the central flaw of harness design: conflation. The harness is the code around the model call. Conflation happens whenever something the model did not cause, such as an infra error, a truncated response, a broken tool or a retry delay, lands in the same column as a genuine model result. The eval then attributes a plumbing problem to Claude. She should read the runner code and data and trace where each of those four artifacts gets recorded before comparing the prompts again.